**Reading, deciding and copying in three areas**

A reviewer working through feedback on a document reads the text, decides on each suggestion, and copies out a prompt. One screen can hold all three jobs: numbered lines with highlighted suggestions at left, a filterable list with Approve, Reject and Comment actions at right, and a prompt output with a Copy Prompt button underneath. That arrangement is the layout defined by the document-critique template in Anthropic's playground plugin (claude-plugins-official on GitHub).